`client.beta.sessions.events.send()` delivers client events, such as a `user.message`, to a Claude Managed Agents session. In the TypeScript SDK it belongs on the second line of a session driver, after the event stream is open and ahead of the loop that reads it:

```ts
const stream = await client.beta.sessions.events.stream(session.id)
await client.beta.sessions.events.send(session.id, {
  events: [{ type: 'user.message', content: [{ type: 'text', text: 'Hello' }] }],
})
for await (const event of stream) { /* ... */ }
```

Swapping the first two calls lets the agent's earliest events be emitted before the consumer is attached, and those events are missed.